The **Create key** wizard in the AWS KMS console, opened from **Customer managed keys**, makes the key for Claude customer-managed encryption keys (CMEK). At the **Configure key** step, four options must be selected:

* **Key type:** Symmetric
* **Key usage:** Encrypt and decrypt
* **Advanced options > Key material origin:** KMS
* **Advanced options > Regionality:** Single-Region key

The next step, **Add labels**, asks for an **Alias**, such as `anthropic-cmek`.